Planning for the day a Claude API credential gets exposed means shortening its useful life and shrinking the places it can be used from. For the first goal, set a key expiration while creating the Developer API key, the secret from the Claude Console that accompanies each request. For the second, turn on IP allowlisting, which is in beta. When you believe exposure has actually happened, stop the key by disabling or deleting it.